A hobbyist programmer has cloned Anthropic's Sandbox Runtime (srt), the tool that restricts a process's filesystem and network access without a container. She wants to know which file to open to see how traffic gets filtered.

The network-filtering proxies are `http-proxy.ts` for HTTP/HTTPS and `socks-proxy.ts` for SOCKS5, both in `src/sandbox/`, where the implementation lives. That folder also holds `sandbox-manager.ts` (the main manager), `sandbox-schemas.ts` (Zod schemas for validation), `sandbox-violation-store.ts` (violation tracking) and `sandbox-utils.ts`. Each platform has its own file: `linux-sandbox-utils.ts` for bubblewrap, `macos-sandbox-utils.ts` for sandbox-exec and `windows-sandbox-utils.ts` for srt-win.

One level up, `src/index.ts` holds the library exports and `src/cli.ts` is the entrypoint of the `srt` command. Shared utilities sit in `src/utils/`: `debug.ts` for debug logging, `settings.ts` for reading settings, `platform.ts` for platform detection and `exec.ts` for command execution.